Class 2, format drift, in the `data-consolidate` skill of Claude for Manufacturing is the same part written with different punctuation, such as `PN-4471-B` versus `4471B` versus `4471_B`. It means nothing about the business, and the skill's reference calls it the most common class by volume and the least interesting. The skill detects it when rungs 1–3 of its normalization ladder, the numbered steps for reconciling keys, produce a match. The proposed fix applies punctuation and case normalization, with the normalization shown.